`Claude Tag version` is a setting on the Advanced tab of a Claude Tag scope page, where a scope is the organization-wide Slack page, a paired workspace or a channel. Its value `New` is offered on these pages, and workspaces and channels also offer `Inherit`, which uses the parent scope's value. Legacy, the earlier Claude in Slack, can no longer be selected. Team organizations that have a single switch on the Slack page don't have this setting at all.